A biostatistician is trying to compare five placebo response rates that are scattered through one dense paragraph, and he keeps losing his place. The copy-editing prompt of Anthropic's Clinical Trial Forecast skill sets a threshold for this case. Where a paragraph carries more than three comparable numbers, Claude is told to move them into a table, or into the existing table if there is one, and to keep the prose for the argument.

A second rule covers what follows a table. Every table gets a short paragraph under it saying what the rows contribute and why they carry their weight. If the input already has such a paragraph, Claude is to keep it and make it readable. Five comparable rates pass the threshold, so they belong in rows with that explanation beneath.